A vineyard's harvest planner runs an agent on Claude Managed Agents and offers growers a "clear this plan" button. The developer wants a checklist to run before the button removes or shelves the session behind a plan.

Two things need verifying before `sessions.delete()` or `sessions.archive()`. First, `sessions.retrieve()` must report a `status` other than `running`. The live event stream announces `session.status_idle` slightly before the queryable status changes, so the event alone is no proof, and a call made too early can fail with a 400.

Second, no workflow run may still be open. With a run open, an archive or a delete might return a 400 even when the status is `idle`, and an archive that succeeds ends the run. If a run is open, the client asks the agent to stop its runs or waits until each one has ended.